A birdwatching app marks a field-guide build as finished when the agent says something like "all species pages are done." After a curator interrupted one build, that sentence never came, and the spinner ran all afternoon even though the pages existed.

The build is a dynamic workflow run, a multi-phase job started by an agent on Claude Managed Agents (beta). When a run ends, the agent normally takes a turn on the ending notice. Following a `user.interrupt`, that turn might not come. The platform still sends `workflow_run.status_ended` for a run that ends after the interrupt, so that event is the signal to watch.

From there the developer has two options. The app can read the run's `result` itself and clear the spinner, or it can send a `user.message` when the curator wants the agent to report on the outcome.